The `user.message` event carries a message from the client to a Claude Managed Agents session (beta). In Python it is sent with `client.beta.sessions.events.send`, which takes the session ID and an `events` list, and the message text goes in a `text` content block. With async tools turned on for the session, the client can send it while a custom tool call is still running.

```python
def send_message(text: str) -> None:
    client.beta.sessions.events.send(
        session_id,
        events=[{"type": "user.message", "content": [{"type": "text", "text": text}]}],
    )
```